**Q: In claude-cookbooks' `review-pr-ci`, I assumed Claude just reads the diff inline and only hunts for bugs. Right?**

Not quite, on either point. The `review-pr-ci` command in anthropics/claude-cookbooks, which reviews a pull request and posts the result to GitHub, tells Claude to delegate the analysis. Claude uses the Task tool with `subagent_type: "code-reviewer"` and passes that agent the diff and the changed files for a thorough review. Bugs are only one of five areas the code-reviewer agent analyzes. The full list is code quality and best practices, potential bugs or issues, security concerns, performance considerations, and documentation and comments. Claude then uses those findings to decide which review action to take.